**Q: Before I sit down with `/demand-intake`, what topics should I be ready to answer no matter how small the demand is?**

Prepare for the eight core questions, which the demand-intake skill in Anthropic's litigation-legal plugin (claude-for-legal repository) always asks. In order, they cover demand type, parties, triggering event, legal or contractual basis, desired outcome, deadlines, prior outreach and distribution. The first question takes one value from a fixed list:

```
payment | breach-cure | cease-desist | employment-separation | preservation | other
```

A letter that fits none of the five named types goes under `other`. A short posture step on tone, response window, marking and signer comes before these eight.